`claude_artifact_invite_accepted` is a Claude Compliance API activity type meaning that a person outside the organization signed in with a verified account and accepted an invitation to an artifact, which they can now open. The `invitee_user_id` field identifies who accepted. The activity is recorded in the artifact owner's organization and can be selected with the `activity_types[]` query parameter:

```
GET /v1/compliance/activities?activity_types[]=claude_artifact_invite_accepted
```